Parallel sessions and subagents are two Claude Code features that solve different problems. Parallel sessions, which are full Claude Code instances each working in its own Git worktree, raise the number of tasks an engineer can have in flight. Subagents, which are scoped helpers running inside one session with their own context window and tool limits, keep each session focused on its own task.